A wind-farm operator is porting its Python maintenance agent to Go, Java and Rust for different sites. The agent starts turbine vibration analyses that take minutes, using async tools on the Claude Messages API: a `tool_result` with `status: "running"` first, the outcome later. One line in the original needs an equivalent in each port:

```python
client = anthropic.Anthropic(max_retries=10)
```

The line matters. The Python SDK's default is 2 retries, and a short API overload would then end the loop while an analysis is running. The ports create the same 10-retry client like this.

Go passes an option:

```go
anthropic.NewClient(option.WithMaxRetries(10))
```

Java uses a builder:

```java
AnthropicOkHttpClient.builder().fromEnv().maxRetries(10).build()
```

Rust also uses a builder, and its `build()` is followed by `?`:

```rust
anthropic::ClientBuilder::from_env().max_retries(10).build()?
```